**Q: Our organization already has zero data retention with Anthropic. Does that simply carry over if we turn on Claude Fable 5.1?**

Not under the standard policy. Claude Fable 5.1 is a Covered Model, a model that Anthropic has designated for additional safeguards, and Covered Models have 30-day minimum retention by default. Accordingly, zero data retention (ZDR) isn't available in workspaces, Claude Enterprise organizations, or third-party platforms (for example Azure Subscriptions) where Covered Models can be accessed. Customers eligible for ZDR can continue using prior Claude models under their existing settings and agreements.

One exception exists for a limited time: eligible customers will receive the option to use ZDR with Fable 5.2, Fable 5.1, and Fable 5 for their own internal business applications, as a transition to Enterprise Frontier Safeguards. Anthropic may modify or withdraw that arrangement.